**`page` query parameter and cursor pagination**

`page` is the optional query parameter that drives pagination on the Claude API's List Spend Limit Increase Requests endpoint, `GET /v1/organizations/spend_limit_increase_requests`. It takes a string, not a page number. The string is an opaque cursor, a value to pass along unchanged, and it comes from the `next_page` field of a previous response. Here `$NEXT_PAGE` holds that value.

```bash
curl -G https://api.anthropic.com/v1/organizations/spend_limit_increase_requests \
    --data-urlencode "page=$NEXT_PAGE" \
    -H 'anthropic-version: 2026-10-21' \
    -H "Authorization: Bearer $ANTHROPIC_API_KEY"
```